ISO 27001:2022 is the Information Security Management credential that Anthropic maintains for its commercial products, such as Claude for Work and the Anthropic API. It is one of two ISO credentials on Anthropic's list. The other, ISO/IEC 42001:2023, deals with AI Management Systems, a different subject. Anthropic's statement about ISO 27001:2022 is made for the commercial products, and consumer plans such as Claude Free, Pro and Max are treated separately.